At a travel agency, Samuel runs a front-desk agent that passes refund questions to one specialist agent and rebooking questions to another. In the OpenAI Agents SDK he set this up with `handoffs=[...]`. His single-agent prototypes are already ported to Claude, and this multi-agent app is the next one.

The equivalent in the Claude Agent SDK for Python is `AgentDefinition` plus the Agent tool. The specialists become subagents, and their names go on `AgentDefinition`. The front-desk agent is configured with `ClaudeAgentOptions`, the config value that carries the model, tools and system prompt and that needs no name of its own. For the port, Samuel replaces his `handoffs=[...]` list with an `AgentDefinition` for the refund specialist and another for the rebooking specialist, used together with the Agent tool.